**Q: Our store inventory only refreshes overnight and it drives everyone crazy. Has Anthropic described anybody fixing that kind of lag with Claude Code?**

A: A sample scenario in Anthropic's Code Modernization Playbook covers a similar case. An unnamed retail chain used Claude Code to convert its self-hosted infrastructure to AWS Lambda functions, which turned cron-based automation, meaning jobs run on a schedule, into real-time updates. According to the scenario, the change eliminated the 24-hour delay in inventory updates and enabled real-time stock checks across stores. The playbook files this example under platform modernization, its term for transforming legacy platforms into modern, scalable architectures.